**Do I need a `chmod` step for skill scripts in a self-hosted Claude Managed Agents sandbox, and could a tool call fire before they've arrived?**

Not if the SDK or the `ant` CLI fetches them. Skills attached to the agent are downloaded into `{workdir}/skills/<name>/` before tool calls begin, so with a workdir of `/workspace` a skill named `reports` lands in `/workspace/skills/reports/`. Both the SDK and the CLI mark the downloaded files executable automatically.

In SDK code, `AgentToolContext` performs the download when you give it `client` and `session_id`, as in `AgentToolContext(workdir=, client=, session_id=)`. The exception is a download routine you implement yourself: in that case setting the file permissions is your responsibility.